**Is there a verbose mode? Swapping my Entra token for a Claude API token only ever says "Authentication failed", and I've been parsing the error body for a hidden reason.**

The error body won't give you one. A rejected Workload Identity Federation exchange returns an opaque `401` of type `authentication_error` with the message `Authentication failed`. The deny reason is recorded in the Claude Console, on the authentication history page at `platform.claude.com/keys/workload-identity?tab=history`.

After reading it, decode the JWT that Microsoft Entra ID issued and compare it with your Anthropic configuration. Four Azure-side causes are the most common:

- Issuer mismatch: `iss` differs from the registered `issuer_url`.
- Token lifetime: the token outlasts the issuer's `max_jwt_lifetime_seconds`.
- Audience mismatch: `aud` differs from the federation rule's `audience`.
- Claim name mismatch: the rule matches a claim that the token lacks.